A pool heater that sells nothing in February is not dead stock. If the owner says its season starts around May 15 and the lead time is 35 days, the decision is due April 10, the season start minus the lead time. The item goes on a dated watch list instead of the slow-mover list. Only the owner can name the season; a quiet month or the item's name is never grounds for inferring one. Should that date come with no sales history, Claude is told to ask before sizing any order. Anthropic's inventory-planner skill, in the small-business plugin, sets these rules.